**Troubleshooting Briefing: Zoom Video SDK for Web**

The partner-built Zoom plugin in Anthropic's knowledge-work-plugins repository includes a skill, `video-sdk/web`, that guides Claude through building browser video sessions in JavaScript or TypeScript with the Zoom Video SDK. It is marked `user-invocable: false`, and its triggers are "video sdk web", "custom video web", "attachvideo", "peer-video-state-change" and "web videosdk". Four problems that it addresses are summarized here with their fixes.

**The SDK script loads unreliably.** Some networks and ad blockers can block `source.zoom.us`, the CDN domain. Allowlist it first. Mirroring or self-hosting, for example by fetching `https://source.zoom.us/videosdk/zoom-video-2.3.12.min.js` with curl and serving the local copy, is worth considering only when your use case permits it and you can keep the versions in sync.

**Code expects `ZoomVideo` after a CDN load.** The CDN script exports `WebVideoSDK` instead. Assign it like this:

```javascript
const ZoomVideo = WebVideoSDK.default;
```

**`getMediaStream()` returns undefined.** It was called too early. Wait until `join()` completes:

```javascript
await client.join(topic, signature, userName, password);
const stream = client.getMediaStream();
```

**Video is not showing.** Check which rendering method the code calls. The skill says to use `attachVideo()`, not `renderVideo()`. The method returns an element, and the code must then append it to a container in the page:

```javascript
const videoElement = await stream.attachVideo(userId, VideoQuality.Video_360P);
document.getElementById('video-container').appendChild(videoElement);
```